**Q: I figured slides generated by Claude would come out cleanly laid out by default. Do I need to say anything about formatting?**

You should, because Claude can make formatting errors when it generates slides. Put the check explicitly in your prompt in Claude.ai. Ask Claude to look for mistakes, to verify that no text or elements overlap, and to use appropriate font sizes so that slides don't become overcrowded. One added instruction covers it: "Check the deck for formatting mistakes, verify that no text or elements overlap, and use font sizes that prevent overcrowding." If a slide still looks cluttered afterward, name that slide and be specific about what should change.